# Code review: a follow-up handler for a Managed Agents Slack bot

A teammate adapted the Claude Cookbook's Slack data analyst bot (April 8, 2026), which uses Claude Managed Agents through the beta methods of the Anthropic Python SDK, and submitted this follow-up function. `app` is the Bolt for Python app.

```python
def follow_up(session_id, channel, thread_ts, text):
    client.beta.sessions.events.send(
        session_id,
        events=[{"type": "user.message", "content": [{"type": "text", "text": text}]}],
    )
    for ev in client.beta.sessions.events.stream(session_id):
        if ev.type == "session.status_idle":
            break
    outputs = client.beta.files.list(scope_id=session_id, betas=["managed-agents-2026-04-01"])
    for f in outputs.data:
        content = client.beta.files.download(f.id).read()
        app.client.files_upload_v2(
            channel=channel, thread_ts=thread_ts, filename=f.filename, content=content
        )
```

**Approved: session reuse.** Sending a new `user.message` to the existing session ID and streaming again is the correct way to take another turn. Conversation history and the container filesystem carry over between turns, so the earlier work is still there.

**Change requested: the event loop.** It branches on one value of `ev.type` only. The stream also emits `agent.message`, whose `content` holds text blocks; ignoring it means the thread never receives the agent's written answer. `agent.tool_use` is available for a progress update, and `session.status_terminated` needs its own branch, separate from `session.status_idle`.

**Change requested: the file loop.** A listing scoped to the session includes uploaded inputs alongside agent output, so `outputs.data` also contains the user's CSV. Add the filter that restricts the loop to generated files such as reports and charts:

```python
        if not f.downloadable:
            continue
```

**Approved: the transfer itself.** Reading each file with `client.beta.files.download(f.id).read()` and passing it to `app.client.files_upload_v2` with `channel`, `thread_ts`, `filename` and `content` matches the cookbook's bot.